`--set server.autoscaling.enabled=false --set server.replicas=2` is the pair of options that starts autoscaled self-hosted Claude Managed Agents servers on Kubernetes after they were stopped for an upgrade, a rollback, or a restore. Without them, the server's usual `helm upgrade` command leaves the servers at zero replicas. Append both to that command for the first of two consecutive runs:

```bash
--set server.autoscaling.enabled=false --set server.replicas=2
```

Should this first run fail, retry it with both options still in place.